**`aia-generation` and matter workspaces**

The `aia-generation` skill in Anthropic's ai-governance-legal plugin checks `## Matter workspaces` in the practice-level CLAUDE.md, a feature disabled by default for in-house users. If it is enabled and no matter is active, the skill asks the user to say `practice-level` or run:

```
/ai-governance-legal:matter-workspace switch <slug>
```

It then loads the active matter's `matter.md` for context and overrides, and writes outputs to:

```
~/.claude/plugins/config/claude-for-legal/ai-governance-legal/matters/<matter-slug>/
```

Claude is told never to read another matter's files unless `Cross-matter context` is `on`.